Matching lifetimes are harmless and mismatched ones are rejected when the last block of a Claude request is marked for caching twice. A developer who already tags that block with `{ "type": "ephemeral" }` and then adds the same value as a top-level `cache_control` gets no extra effect from the addition. Giving the two different TTL values instead brings a 400 error from the Messages API. Both outcomes are edge cases of automatic caching meeting an explicit cache breakpoint.